An engineering-calculation assistant on Claude Opus 5 (`claude-opus-5`) handles both quick unit lookups and difficult structural reviews. Its developer has been adding phrases like "try really hard" or "keep it quick" to prompts in the hope of steering how much work the model puts in.

Effort is the primary control for steering Claude Opus 5, and it is the setting to reach for first. The model supports the full ladder of five levels: `low`, `medium`, `high`, `xhigh`, and `max`. The top level, `max`, is meant for capability-critical work, so the structural reviews are the natural place for it, while the lookups can use a lower level.

One limit applies at the top of the ladder. Claude Opus 5 allows thinking to be disabled only at `high` or below, so requests at `xhigh` or `max` must leave thinking on.